"How do I kill this one secret?" asks the Primary Owner of a commercial laundry service. A connect token for the Claude Enterprise MCP tunnel that serves the route-planning assistant was emailed to the wrong distribution list, and two depot hosts use it.

On the tunnel's page, opened from **Organization settings > Tunnels** in claude.ai, tokens are listed under **Setup tokens** and **Connect tokens**. Each shows a partial **Token** value. The Owner matches that fragment against the emailed string, opens the token's three-dot menu, and selects **Revoke**.

The engineer who runs the tunnel stack should expect an outage at both depots. Every cluster or host that uses a revoked connect token disconnects and stays that way until it gets a new token. For each one, the Owner creates a replacement under **Connect tokens** and sends it through the company's secrets manager.